# Reviewer's checklist: confidence scores and physics scores together

A binder panel can be filtered on predictor confidence, on interface physics, or on both. This checklist applies the thresholds reference of the binder-gauntlet skill in anthropics/life-sciences to a report that uses them.

**Is the claimed gain from AlphaFold2 (AF2) filtering stated correctly?** Bennett et al. (Nat Commun 2023) give two kinds of result. The retrospective estimate is a nearly 10-fold rise in success, and the prospective result is 8- and 30-fold higher success for two AF2-filtered libraries over physics-filtered ones. Of RFdiffusion's two orders of magnitude, Watson et al. (2023) credit one to this kind of filtering.

**Is physics given its proper weight?** Bennett found that Rosetta ddG discriminated worse than AF2 pAE (predicted aligned error) but "remains an effective filter". The score ipSAE, an interface-restricted pTM derived from the PAE matrix in which higher is better, is best combined with physics descriptors. For 3,766 lab-tested designs, AlphaFold3 ipSAE_min had 1.4× the average precision of ipAE, with performance varying by target (the reference cites Dunbrack and Overath et al., both bioRxiv 2025).

**Were BindCraft's confidence marks verified?** The reference lists pLDDT > 0.8, i_pTM > 0.5 and normalised i_pAE < 0.35, to be checked against `default_filters.json` before quoting. BindCraft also filters on a bound-vs-unbound binder RMSD below 3.5 Å.

**Are BindCraft's interface filters presented as orientation?** The methods of Pacesa et al. 2025 report shape complementarity > 0.60, > 3 interface H-bonds, < 4 unsatisfied buried polar atoms at the interface and binder surface hydrophobicity < 35 %. A report that quotes them as exact should first confirm inequality inclusivity in `default_filters.json`.